An agent on the Claude API that carries many tool definitions pays for tools it may never call. Anthropic measured a 45% saving with 500 definitions attached and a 20% saving from deferring the toolset of a GitHub MCP server, with quality intact for tools a task never needs. Those results come from tool search. Cutting unneeded input tokens, a lever called input trimming, lowered a small triage agent's bill by another 21% to 26% at neutral latency.